**We have lots of code built on the beta Skills response types and no time to migrate this quarter. Can we still bump the Anthropic SDK to the newest release?**

Hold off if you depend on those types. SDK releases that still send `skills-2025-10-02` from `client.beta.skills` are typed to the beta Skills API shapes, so stay on one of them until your code is migrated.

That means a release earlier than Python 1.2.0, TypeScript 0.122.0, Go 1.68.0, Java 2.59.0, PHP 0.45.0, Ruby 1.67.0, or C# 12.44.0. From those versions on, `client.beta.skills` drops the header and returns the same shapes as `client.skills`. Waiting is supported: migration is optional, and requests carrying `skills-2025-10-02` continue to work and continue to return the beta response shapes.